Security, availability, processing integrity, confidentiality and privacy make up the key requirements that Anthropic's Operations plugin attaches to the compliance framework for service organizations. That framework is SOC 2, as summarized in the plugin's `compliance-tracking` skill, which tells Claude to help with compliance tracking and audit preparation and is published in the anthropics/knowledge-work-plugins repository.